A scheduled meeting in the Zoom plugin's meeting lifecycle example is created with `"type": 2`, the value for a fixed date and time. Next to the type, the body supplies `topic`, `start_time`, `duration`, `timezone`, `agenda` and `settings`. The start time is a timestamp written like `2025-03-15T10:00:00Z`, and the time zone is a name like `America/New_York`. Here `settings` is shortened to one option:

```json
{
  "topic": "Q1 Planning Meeting",
  "type": 2,
  "start_time": "2025-03-15T10:00:00Z",
  "duration": 60,
  "timezone": "America/New_York",
  "agenda": "Discuss Q1 goals and milestones",
  "settings": {
    "waiting_room": true
  }
}
```